**Parallel workers and the Claude Academy enrollments limit**

Several workers reading Claude Academy enrollments together face two limits: the Admin API's overall rate limit and a separate one that belongs to `GET /v1/organizations/academy/enrollments`. Run the calls one after another instead, with a single request in flight. If your organization still sends too many, the endpoint responds with a 429. Pause before retrying, for the number of seconds that the response states in its `retry-after` header.